**My nightly cleanup and a live agent both touch one memory**

*A cron job rewrites `/team/oncall.md` in a Claude Managed Agents memory store while sessions may be editing it. Can the job notice if someone got there first? Python.*

Yes, with optimistic concurrency. Read the memory, then send the hash you read back as a `precondition` on the update:

```python
mem = client.beta.memory_stores.memories.retrieve(memory_id, memory_store_id=store.id)
client.beta.memory_stores.memories.update(
    mem.id,
    memory_store_id=store.id,
    content=mem.content + "\nRotation reviewed.",
    precondition={"type": "content_sha256", "content_sha256": mem.content_sha256},
)
```

If the stored hash no longer matches, the API returns `409` with `memory_precondition_failed_error`. The job should then retrieve the memory again, apply its change to the fresh content, and retry with the new hash. Memory stores are in public beta, and the SDK sets the `agent-memory-2026-07-22` header on these calls for you.